Error `AADSTS50001` comes from an Azure managed identity endpoint, and `AADSTS500011` comes from the Microsoft Entra token endpoint. Both carry the message "resource not found in tenant". During Claude API federation setup, either one means the app registration that represents the Claude API audience is missing. Entra issues tokens only for an audience that exists in the tenant as an app registration with a service principal, so create it before requesting tokens.